`switch block.Name` is where application code chooses which function to run in the tool-calling pattern of the Anthropic Go SDK, with cases such as `case "get_coordinates"`. It sits inside a `for` loop that has no iteration limit. Every pass calls `client.Messages.New` with the updated messages and the same `Tools`, runs whatever the Claude API response requests, and collects the outputs in `toolResults`. The loop ends when a response has no tool use block:

```go
if len(toolResults) == 0 {
	break
}
messages = append(messages, anthropic.NewUserMessage(toolResults...))
```